**Serving the script's arguments and Windows path from a server**

Amara's team delivers Claude Desktop on 3P settings from a bootstrap server. The server already sends the path of the script that fetches inference tokens. She now wants it to send an environment argument and a separate path for Windows laptops as well.

That script is a credential helper, and a bootstrap server can deliver both `inferenceCredentialHelperArgs` and `inferenceCredentialHelperWindows`. Each falls under the same user-consent rule as the helper path. In the nested response format, `bootstrap-config-v2`, the settings are named `args` and `commandWindows`, and they sit next to `command` in `inference.credential`. This excerpt shows only those fields:

```json
{
  "inference": {
    "credential": {
      "command": "/opt/corp/bin/corp-cred-helper",
      "commandWindows": "C:\\Program Files\\Corp\\cred-helper.exe",
      "args": ["--environment", "production"]
    }
  }
}
```

Windows devices run the `commandWindows` executable with the same arguments as the main helper.